**Q: I'm new to building with Zoom. Does the Zoom plugin for Claude have anything to help when the Probe SDK misbehaves?**

Yes. The Zoom plugin, a partner-built Claude plugin in Anthropic's knowledge-work-plugins GitHub repository, includes a troubleshooting guide titled "Probe SDK Common Issues". It covers six problems: denied permissions or missing streams, no media devices detected, a video diagnostic that fails to render, a network diagnostic that never completes, report field mismatches in app code, and residual resource usage after diagnostics. Each problem is laid out as symptoms you might see, followed by checks to run. The file sits at `partner-built/zoom-plugin/skills/probe-sdk/troubleshooting/common-issues.md` in that repository.